Plugin authors marking a release in git gained a dedicated tool in Claude Code 2.1.118 (April 23, 2026). It produced the release git tag for a plugin and came with version validation, so tagging and the version check were handled by one command. That command, part of the `claude plugin` group, was the following:

```bash
claude plugin tag
```